**Specification: a form validator for Managed Agents domain lists**

An internal admin form lets staff type the domains for a Claude Managed Agents agent (beta header `managed-agents-2026-04-01`). The values go into `allowed_domains` or `blocked_domains`, the lists that restrict the `web_search` and `web_fetch` tools. The form mirrors the API's format and limit rules so that mistakes surface before submission.

*Whole list*
1. Accept 1 to 64 entries.
2. Refuse a repeated domain. Treat `www.example.com` and `example.com` as distinct.

*Each entry*
3. Length is 1 to 255 characters.
4. The value is a plain hostname for a registrable domain name or a subdomain of one, made of ASCII letters, digits, hyphens, underscores and dots. One trailing `/` is harmless because the API ignores it.
5. For non-ASCII input, ask for the `xn--` (Punycode) form.
6. Refuse `https://example.com` (scheme), `example.com:443` (port) and `*.example.com` (wildcard), and suggest `example.com`. Do the same for a path on a `web_fetch` entry, such as `example.com/*`. A `web_search` entry may have a path.
7. Refuse every IP address: IPv4, IPv6, bracketed, or shorthand like `127.1`.
8. Refuse bare top-level domains and registry suffixes (`com`, `co.uk`, `gov.uk`) and single labels (`intranet`).
9. Refuse credentials, whitespace, and labels that begin or end with a hyphen.
10. Refuse `localhost` and hosts ending in `.localhost`, `.local`, `.internal`, `.localdomain` or `.invalid`.

*Server errors*
The API runs its own validation when an agent is created or updated, and when a session that supplies `tools` is created or updated. Format and limit violations come back as a 400 `invalid_request_error`. A format error identifies the list and a zero-based position:

```
allowed_domains.0: IP addresses are not supported; provide a plain hostname like "example.com"
```

The form uses that index to highlight the offending row, with `0` meaning the first one.